`ant auth login --profile <name>` signs in to the Claude API under a named profile of the Anthropic CLI, creating that profile if it doesn't exist yet. The browser then shows a picker for the organization and workspace. The `--workspace-id` flag binds the profile straight to a given workspace and skips that picker.

```sh
ant auth login --profile <name>
ant auth login --profile <name> --workspace-id wrkspc_01...
```